`oauth.clientId` is not for the administrator to set when a Claude Desktop on 3P `managedMcpServers` entry has `oauth.mode` set to `hosted`, the Anthropic-hosted client identity that requires Claude.ai sign-in. In that mode Claude.ai fills the field in, and its value is the URL of Anthropic's hosted client-metadata document. A hosted entry is therefore written without it:

```json
"oauth": {
  "mode": "hosted",
  "authorizationServer": ["<issuer>"]
}
```